**Timeline: from startup to tool call on a self-hosted Claude Managed Agents server**

This sequence follows a server whose inference provider, the service that answers its model calls, is the default Claude API.

**Startup.** The server asks the Claude API whether its credential for model calls is valid. No inference runs. If the server obtains that credential from a service, the issuing services are among its destinations too.

**Every 60 seconds afterward.** The credential check repeats at this pace unless `health.check_interval` is changed.

**First model call of a session.** The server sends the conversation so far and adds up to three headers, shown here with placeholders:

```
anthropic-managed-agents-session-id: <ID of the session that the call serves>
anthropic-managed-agents-agent-id: <ID of that session's agent>
anthropic-managed-agents-environment-id: <ID of that session's environment>
```

The server generated these IDs. They contain no name and no content, although each encodes the time of its creation. Anthropic can use them to attribute usage to a session, agent, or environment, and no setting disables them.

**After a shell tool runs.** The next model call includes the tool's input and its result along with the earlier prompts, so tool output leaves the network as part of the conversation.

**A web search.** Web search and web fetch are off until they are enabled in the server's settings. Once on, the inference provider runs them where it offers them, and the server opens no connection of its own for them.

**With another provider.** Under Microsoft Foundry the server has no direct connection to Anthropic, yet Anthropic still operates the model and processes the calls. A provider that lists its models on a separate service adds a connection to the cloud provider's model-listing service.